**Q: So I ran the OpenShell demo for Claude Managed Agents and now there's a pending rule for example.com that I never wrote. Does that mean OpenShell already opened the host up after the curl got blocked?**

No, nothing has been opened. NVIDIA OpenShell drafts rules from blocked connections, and this command lists them for the sandbox named in `$sandbox`:

```sh
openshell rule get "$sandbox" --status pending
```

None of the drafted rules applies until a person approves it. The `openshell-sandbox` setup skill in `anthropics/claude-quickstarts` says to read the list as a summary of what was blocked, which in the demo is one rule for `example.com`. It also says not to approve a drafted rule to make the demo pass, and to leave the gateway's approval mode on manual.